# Worked example: retiring a model across two agents and a schedule

A team runs two agents on Claude Managed Agents (beta). A research agent gathers material. A report agent lists the research agent, and a scheduled deployment starts sessions with the report agent every night. The research agent's model has a retirement date on the Model deprecations page, and the platform will not switch models for the team, so they plan the work ahead of that date.

**What happens if they wait.** Once the model is retired, creating a session with the report agent returns a 400 error, because an agent in its list uses the retired model. Were the deployment's agent itself on a retired model, the next scheduled run would fail and the deployment would stop starting sessions.

**Step one: the listed agent.** The team updates the research agent to a supported model. This yields a new version of the research agent, yet the report agent's list still refers to the old version.

**Step two: the listing agent.** They update the report agent so that its list references the new research version. That update gives the report agent a new version of its own.

**Step three: the deployment.** Scheduled deployments hold on to the old agent version, so the nightly job still points to the earlier report agent. The team moves the deployment to the new version.

**Step four: pins.** A separate service pins a report agent version when it creates sessions. Pins also keep the old version, so the team changes that pin to the new one.